**Update rules for a `multiagent_20261001` block**

An agent update in Claude Managed Agents (beta) that keeps the `multiagent_20261001` type changes only what it sends. A setting or field that is left out retains its stored value. One sent as `null` takes its default, and so does everything inside it, whatever was stored. A `predefined_agents` list that is sent replaces the stored list. The update below resets `advisor` to its default of disabled and leaves `workflows` and `subagents` untouched. This type isn't offered on Amazon Bedrock.

```json
{
  "multiagent": {
    "type": "multiagent_20261001",
    "advisor": null
  }
}
```